A property-management admin uses a vendor whose API answers on several regional subdomains of `example.com`. To avoid listing each one while connecting it to Claude Tag, he considers typing a single asterisk.

The **Allowed websites** field of a Claude Tag custom connector (the form for services with an HTTP API that aren't in the connector list) doesn't accept `*` alone. A credential is always limited to specific hosts, and it is sent only to the hosts listed in this field.

He can enter a host such as `api.example.com`. A wildcard is also allowed as the leftmost label, so `*.example.com` suits a vendor with several subdomains. Any host that he leaves off the list doesn't receive the credential.